**Which research index does OurResearch maintain?**

A nonprofit named OurResearch maintains a body of scholarly data whose license is CC0. That data covers research works such as journal articles and preprints, the citations among them, and profiles of their authors. It is the data of OpenAlex, the research index available to Claude through a marketplace connector. The connector's listing states it in one line: "The data is CC0 and maintained by OurResearch, a nonprofit."